A regional bank's endpoint administrator, Farah, wants to lock tool permissions on the MCP servers that plugins provide. Some machines are centrally managed, a few test machines are set up by hand, and one department pulls its settings from a server. She is unsure which of these routes will accept the setting.

For Claude Desktop on third-party (3P) deployments, the labels under a key in the configuration reference answer this. A key that carries neither the "MDM only" nor the "Admin Console only" label can be set in an MDM (device management) profile, set in the local configuration file, or returned from a bootstrap server, the HTTPS endpoint that sends a per-user JSON configuration.

The key Farah needs, `orgPluginSettings` (since version 1.8089.0), has neither label, so all three routes work. She updates every device first, because an older version ignores that list and enforces no locks.